Coordinated changes across several repositories written in different programming languages, carried out by Claude Code, Anthropic's terminal-based coding tool, formed the ultimate vision of one Indian fintech company. Its roadmap also listed repository-level knowledge indexing, so that the system could grasp the context of complex, multi-repository environments. The intended benefit was developers working end to end with greater efficiency. These plans were CRED's, as set out in Anthropic's customer story.